Someone who received a tarball or repo path from Anthropic's healthcare plugin maintainers registers it in Claude Code by running `/plugin marketplace add /absolute/path/to/folder-containing-.claude-plugin`, using the absolute path of the folder holding `.claude-plugin`. Everyone else adds the GitHub marketplace with `/plugin marketplace add anthropics/healthcare`. The install command follows the pattern plugin-name @ marketplace-name:

```
/plugin install healthcare@healthcare   # plugin-name @ marketplace-name
```

The result is Claude for Healthcare, the plugin that includes the Contract Reasoning skill.